A grants team kept its review instructions and scoring documents in one common workspace in Claude for Government Web. Now that they use the desktop app, their lead, Priya, is hunting for the button that opens a project to everyone.

She won't find it, because Claude Desktop connected to Claude for Government has no shared projects. The replacement splits what the shared project held into two parts. Its instructions become a skill, which teaches Claude one task the team's way and can be reused. Its reference files go into a shared folder.

For Priya's team, the review instructions turn into a skill that gets passed to teammates, and the scoring documents move to a OneDrive or SharePoint folder that the whole team can open. In both steps she follows her agency's policies for sharing data.